**Onboarding notes: the conversation history in an interleaved-thinking loop (Python SDK)**

New teammates on our Messages API agent maintain the `messages` list, so here is its shape. Interleaved thinking is the reasoning that Claude Opus 5.6 can do between tool calls, and it arrives as thinking blocks in the responses.

After one tool call, the list has three entries:

```python
tool_use_id = "toolu_01D7FLrfh4GYq7yT1ULFeyMV"

messages = [
    {"role": "user",
     "content": "Will product MUG-7 sell out before a reorder lands?"},
    {"role": "assistant", "content": [
        {"type": "tool_use", "id": tool_use_id,
         "name": "get_record", "input": {"id": "MUG-7"}}]},
    {"role": "user", "content": [
        {"type": "tool_result", "tool_use_id": tool_use_id,
         "content": "stock: 140, sales by week: 20, 35, 61, "
                    "suppliers: SUP-2, SUP-5"}]},
]
```

**Pairing.** The `tool_use` block carries `id`, `name` and `input`. The `tool_result` travels in a user message and points back to the call through a `tool_use_id` with the same value.

**Completeness.** The assistant entry is Claude's earlier response, returned whole. This sample holds only a `tool_use` block, but any thinking blocks in the response stay in place when the next result goes out. Dropping or clearing one also invalidates more of the cache, since more thinking blocks sit between tool results.

**Sizing.** The request goes out with `model="claude-opus-5-6"` and `max_tokens=16000`. That limit covers one request and not the full loop. For tasks with many tool calls, account for interleaved thinking when choosing output limits and when estimating cost.